Answers in a retrieval augmented generation (RAG) system should be grounded in the retrieved documents, and they should start directly with the content. The Claude Cookbook RAG guide from July 2024 asks for both at the end of its answer-generation prompt. For a direct start, the last line requests the answer without preamble such as 'Here is the answer'. For grounding, the line before it reads: "Please remain faithful to the underlying context, and only deviate from it if you are 100% sure that you know the answer already." These instructions belong to the prompt of `answer_query_advanced`, the guide's Level 3 Python function.